# Questions and answers on `anthropic_beta_memories`

These questions concern the data source in the Anthropic Terraform provider (public beta) that lists the memories of a memory store and returns them in `items`.

**Must the memory beta value be added by hand?**
No. The value `agent-memory-2026-07-22` goes out in the `anthropic-beta` header on every request from this data source. The optional `betas` argument, a list of strings, exists for additional values, which are sent alongside that one and alongside the provider's own `betas`.

**What should stay out of `path_prefix`?**
Secrets and personally identifiable information should stay out. The argument filters memories by the start of their path, and its value shows up in request URLs.

**Why is `content` null?**
The response is using `view=basic`. Otherwise, `content` holds the memory's UTF-8 text.

**How large can that text be?**
The ceiling is 100 kB, which is 102,400 bytes.

**Can the size be read without fetching the text?**
Yes. `content_size_bytes` states the size in UTF-8 bytes and is set no matter which `view` is in use.

**Which dates does an item carry?**
There are two, both formatted as RFC 3339: `created_at` for when the memory was created and `updated_at` for when it was last changed.

**Who made the last change?**
The answer is on the memory version. Follow the item's `memory_version_id` to the version it references and read that version's `created_by`.